An account manager with no finance background finds dense, number-packed company profiles tiring and wants something he can read comfortably on the train.

Among the formats in the S&P Global plugin's tear-sheet skill, the Sales/BD (business development) template is meant to be the warmest, most readable one. Its content remains rigorous, but the formatting should feel like a briefing memo, not a data terminal.

Two settings carry this out. Body text uses the full 9pt (size: 18) with no compression, putting readability over density. Body paragraphs use 1.15x line spacing, slightly more generous than the default. The template describes itself as the one where whitespace is a feature, not waste. Its default length is 1-2 pages, with readability prioritized over compression.